`event.delta.text` holds the next piece of response text in a Claude API stream read through the TypeScript SDK. Code reads it once it has confirmed that `event.type` equals `"content_block_delta"` and that `event.delta.type` equals `"text_delta"`. Passing the value to `process.stdout.write` shows the reply as it is produced.

```typescript
import Anthropic from "@anthropic-ai/sdk";

const client = new Anthropic();

const stream = client.messages.stream({
  model: "claude-opus-5-6",
  max_tokens: 64000,
  messages: [{ role: "user", content: "Explain how tides work" }],
});

for await (const event of stream) {
  if (
    event.type === "content_block_delta" &&
    event.delta.type === "text_delta"
  ) {
    process.stdout.write(event.delta.text);
  }
}
```